Two teams at a car-sharing company share one design note for a damage report agent. The note was drafted from Python code and says to set `mount_path`. The billing team writes C#, the fleet team writes PHP, and neither can find a field spelled that way.

Both are looking for the same setting in Claude Managed Agents (beta, header `managed-agents-2026-04-01`): the optional parameter that decides where an uploaded file is placed in the session's sandbox. Its spelling follows the SDK language. The C# and Go SDKs call it `MountPath`, while the Java and PHP SDKs call it `mountPath`.

The billing team therefore sets `MountPath` on entries in the array that C# names `Resources`, and the fleet team sets `mountPath` inside `resources`. The behavior matches across languages: a value of `/data.csv` puts the file at `/mnt/session/uploads/data.csv`.